The Google Sheets workbook produced by the tabular-review skill, from the corporate-legal plugin in Anthropic's claude-for-legal repository, has four sheets:

- `Review` is the main grid.
- `Flags` has one row per flagged cell.
- `_schema` holds the column definitions from `.review-schema.yaml`.
- `_summary` gives counts, flagged columns and a verification reminder.

The layout mirrors the skill's Excel workbook, with the same sheets and the same semantics.